Timetables for small schools come out right almost every time in a scheduling tool built on the Claude API, and those are the examples its developer grabbed for a cost test. Left out was the school with shared teachers and a split campus, which has caused trouble before.

That school belongs in the sample. The test is an effort sweep, a replay of the same requests at each `output_config.effort` level on a model that exposes an effort parameter, comparing pass rate and mean cost. Curves are flattest on easy tasks, so a sample of easy schools makes the lowest level look sufficient. Higher effort earns its cost on the hard tail of the workload.

He adds at least one case known to be hard and runs it at every level. Hard work does not automatically need high effort, and only the sweep shows whether more effort buys accuracy here.